# Organization rate limits in the Claude API

The Claude API reports the Messages API rate limits of an organization through List Organization Rate Limits, `GET /v1/organizations/rate_limits`, an endpoint in the beta organization API.

Limits are reported per rate-limit group. A group is either a model family or a category of API surface, such as the Message Batches API or the web search tool. The endpoint returns one entry for each group, and that entry holds all the limiter values that apply to the group.

The response body has two top-level fields. `data` is an array of `BetaOrganizationRateLimit` entries, and `next_page` is a pagination cursor. Every entry carries five fields: `type`, which is always `"rate_limit"`, along with `id`, `group`, `limits` and `models`.

```json
{
  "data": [
    {
      "id": "id",
      "group": { "id": "id", "display_name": "display_name", "type": "model_group" },
      "limits": [{ "type": "type", "value": 0 }],
      "models": ["string"],
      "type": "rate_limit"
    }
  ],
  "next_page": "next_page"
}
```

The `group` field says what the entry's limits govern. It takes one of six object forms:

- `BetaOrganizationRateLimitModelGroup`
- `BetaOrganizationRateLimitBatchGroup`
- `BetaOrganizationRateLimitTokenCountGroup`
- `BetaOrganizationRateLimitFilesGroup`
- `BetaOrganizationRateLimitSkillsGroup`
- `BetaOrganizationRateLimitWebSearchGroup`

The numbers themselves are in `limits`, an array of `BetaOrganizationRateLimitValue` objects. Each object pairs a `type` string naming the limiter, for example `requests_per_minute` or `input_tokens_per_minute_cache_aware`, with a numeric `value` that holds the configured limit for that limiter. A reader therefore takes `group` to learn what is limited and `limits` to learn by how much.